Developers who want to swap Zoom's standard gallery view for a video layout of their own design can do so with the Zoom Layers API. One written walkthrough of this use case lives in Anthropic's GitHub repository knowledge-work-plugins, inside the partner-built Zoom plugin for Claude. That document is titled "Immersive Experiences" and is stored at `skills/general/use-cases/immersive-experiences.md` within the plugin's directory.